**Q: How do I see which files were attached to a given prompt in Claude for M365 traces, and why do the MIME types sometimes disagree?**

Read the `file_upload` events on the turn's root span, `agent.query`. Each event describes one attached file with three attributes:

- `file_id`: the same value as `file.upload.file_id` on that file's `file.upload` span, so you can join the two
- `mime_type`: the file's MIME type
- `content_category`: `image`, `document` or `other`

The types can disagree because `file.upload.mime_type` records what the browser reported before the upload, and the event's `mime_type` can differ from it.

Every collector that receives spans gets all three attributes, whichever content categories it receives. Custom OpenTelemetry collectors are available for Claude Enterprise and direct-provider deployments.